**`max_tokens: 0` as the successor to one-token warm-ups**

`max_tokens: 0` makes the Claude Messages API write the prompt cache and return an empty `content` array. It is preferred over sending `max_tokens: 1` because there is no single-token reply to discard, no output tokens are billed, and the request's intent is unambiguous. The preference holds where the request allows it: zero is rejected with `stream: true`, `thinking.type: "enabled"`, `output_config.format`, a `tool_choice` of type `"tool"` or `"any"`, and inside Message Batches requests.